A CI job or similar workload that sends structured outputs requests to the Claude API takes its token from Workload Identity Federation. A Developer API key is another option and can replace the token. A developer who has signed in with the `ant` CLI can pass that sign-in's access token, alongside the content type and version headers, in a cURL call to `https://api.anthropic.com/v1/messages`:

```bash
-H "content-type: application/json" \
-H "anthropic-version: 2026-10-21" \
-H "Authorization: Bearer $(ant auth print-credentials --access-token)"
```

The command that fills in the token is `ant auth print-credentials --access-token`.